At the end of its weekly job, a science-fair project idea generator holds a Python list of declined requests, already rebuilt for a different model. Some weeks the list is empty. The developer wants one final step that sends the list only when it has items and logs something to track.

With the Anthropic Python SDK, the second Claude Message Batch is created like this:

```python
if retries:
    batch = client.messages.batches.create(requests=retries)
    print(batch.id)
```

`client` is an `anthropic.Anthropic()` instance. `retries` contains one item per refused request, each with its `custom_id` and a `params` object naming the new model. A refused request is one whose result in the first batch was `succeeded` with the stop reason `refusal`. The `if retries:` guard skips the call in weeks with no refusals, and `batch.id` is the new batch's ID for the log.